# How to add a route to a Claude Enterprise MCP tunnel with Helm, Argo CD, or kubectl apply

A route tells the proxy in your tunnel stack which internal MCP server a name stands for. Repeat the steps below on every cluster that runs the stack. If you deploy with Argo CD, switch off automated sync while you do them.

1. **Look at the proxy's server certificate.** The route creates a new hostname, and the certificate has to cover it. A wildcard certificate does so already, including the one from the setup component. Any other kind of certificate must be renewed with one that covers the new hostname as well.

2. **Put the route in the chart values.** All three deployment methods use `gateway.config.routes`. Dots in setting names stand for nested keys, so the values look like this:

```yaml
gateway:
  config:
    routes:
      docs: http://docs-mcp.example.corp:8080
```

3. **Review the proxy settings.** These also sit under `gateway.config`, and all routes share them. Leave in place whatever your other servers depend on, and if an `upstream` key exists, edit that one.

4. **Update the egress policy if it is on.** With the Helm chart's egress policy enabled, the new server also belongs in `networkPolicy.egress.mcpServers`. This is a top-level value, outside `gateway.config`. The first entry in that list ends the default rule that allows all pods in the release's namespace. When the list is empty today, enter your other servers at the same time as the new one.

5. **Apply the change** to the running tunnel stack.